Charlie Tafoya, Co-Founder and CEO of the private equity analytics platform Chronograph, explained in Anthropic's case study why his company works with Anthropic. "Anthropic's commitment to AI safety makes them the partner we want for long-term LLM implementation across our company and client use cases," he said, LLM meaning large language model. Tafoya added that Claude for Financial Services lets Chronograph provide seamless, secure data exchange for the two companies' mutual clients within a trusted technology ecosystem.